**Which credentials does Claude's Usage and Cost API accept?**

It requires Admin API credentials, because the legacy Usage and Cost API endpoints (`/v1/organizations/usage_report/messages` and `/v1/organizations/cost_report`) are part of the Admin API. Three kinds work:

- A Console Admin API key, which looks like `sk-ant-admin01-...`
- An access token with the `org:admin` scope
- A personal or service account key scoped to the organization

This cURL call passes an Admin API key in the `x-api-key` header:

```bash
curl "https://api.anthropic.com/v1/organizations/usage_report/messages?\
starting_at=2025-01-01T00:00:00Z&\
ending_at=2025-01-08T00:00:00Z&\
group_by[]=model&\
bucket_width=1d" \
  -H "anthropic-version: 2026-10-21" \
  -H "x-api-key: $ANTHROPIC_ADMIN_KEY"
```